Switching an extraction job to `claude-fable-5-2` or `claude-mythos-5-2` keeps open the option of sending a JSON schema and receiving a response that follows it. The other Fable choices with this ability are `claude-fable-5-1` and `claude-fable-5`. For Mythos, the remaining choices are `claude-mythos-5-1`, `claude-mythos-5` and `claude-mythos-preview`. All seven are supported models for structured outputs, a stable feature of Claude Platform.